"Free" and "safe" are words to keep out of a description of a Claude API latency change, and using them is a failure mode in latency optimization. No change is free, safe or unable to alter answers until the project's eval says so. For a low-risk option, the accurate wording is "least likely to change the answers", stated together with what would check it. A developer proposing streaming, for example, can rank it that way if it fits and name an eval run as the check.